**Month End Closer**

Month End Closer is a plugin listed in the Claude marketplace on claude.com. It is built for month-end close work, the accounting routine of finalizing an entity's books at the end of a period. Its listing sums up the coverage in three items: accruals, roll-forwards and variance commentary. The listing page carries an "Add to Claude" button.